The head of IT at a regional manufacturer has two priorities this year. She must retire an old order-management application, and she must get a group of recent hires contributing. She wants to know whether the coding agents that her developers adopted are helping with either job.

Anthropic's guide "Scaling agentic coding across your organization" names a measure for each. Migration acceleration is the reduced time to migrate off legacy codebases onto modern systems, so for the old application she would look at how long the move takes. Onboarding speed looks at new hires' time to productivity, so for the recent hires she would look at how long they need to become productive. Both belong to the six approaches that the guide says teams use to quantify agentic coding's impact beyond counting lines of code.